**The `oauth` block in the MCP Inspector catalog file**

Each server entry in the MCP Inspector's catalog file can carry an `oauth` block, which holds OAuth settings for that one MCP server. The block contains the per-server client id and secret, the scopes, the enterprise-managed flag, the DPoP (sender-constrained tokens) setting and the step-up policy, which governs re-authorizing when a request needs more scopes. For example, this block turns on DPoP for a server:

```json
"oauth": { "dpop": true }
```